**MCP Roots message flow**

The Roots exchange in Model Context Protocol (MCP) version `2026-07-28`, where the feature is deprecated, lets a server obtain the client's relevant filesystem locations in three messages. First, the client sends `tools/call` with id 1. Second, the server replies with an `InputRequiredResult` containing a `roots/list` request. Third, the client sends `tools/call` again under a new id, 2, this time carrying `inputResponses` with the roots together with the `requestState`.